**If I leave out grouping on Claude's usage analytics endpoint, do I get a log of individual requests?**

No, you get the opposite of a log. The Usage and Cost Analytics API (beta) returns aggregates, and each row stands for one combination of the dimensions listed in `group_by[]`. Grouping by `model` and `service_tier`, for example, gives a row per model-and-tier pairing.

When you send neither `group_by[]` nor `time_bucket_width`, nothing splits the data, so the response is a single row that totals the whole range. This Python SDK call yields one row for all of September:

```python
import anthropic

client = anthropic.Anthropic()

rows = client.beta.organization.analytics.usage.list(
    starting_at="2026-09-01T00:00:00Z",
    ending_at="2026-10-01T00:00:00Z",
)

for row in rows:
    print(row.usage.requests, row.usage.total_tokens)
```